The marketing staff at Owen's publishing house are supposed to use Claude Desktop by signing in to claude.ai, but leftover provider settings from an engineering pilot are on some of their laptops. Owen wants those laptops pinned to the ordinary experience.

He sets `deploymentMode` to `1p` in the managed source, such as an MDM profile or registry policy. With `1p`, the app always runs as standard Claude Desktop and ignores inference provider and bootstrap keys, the settings that connect it to an organization's own provider or configuration server. The key requires Claude Desktop 4.16336.0 or later.

For engineers who need both standard Claude Desktop and Claude Desktop on 3P (the mode that runs on the organization's provider), Owen can use `any`, which is the same as leaving the key unset. Where users can switch, the two modes share some data on the device.